Approval is a prerequisite for offering Enterprise Frontier Safeguards (EFS) to customers on Claude Platform: Anthropic must have approved the company before setup begins. The approval has a limit, since not every approved company can offer EFS for a promptable offering. Once approval is in place, an Organization Admin performs every setup step, working in the organization that carries the customers' traffic.